**Q: Pricing A/B tests and auto-enrolling users in a new feature both sound routine to me. Why would the claude-for-legal triage skill slow down on them?**

Both appear in the trap table of the `is-this-a-problem` skill, a list of questions that sound simple but may not be, in the product-legal plugin of Anthropic's anthropics/claude-for-legal repository. On a pricing-page test, the skill notes that differential pricing by segment can implicate consumer-protection and anti-discrimination regimes, so it flags the question, routes it for research and asks: "Are both arms seeing the same price for the same thing? How are users assigned to arms?" On auto-enrollment, it notes that default-on behavior for users who previously opted out can implicate consent and consumer-protection rules. There the catch question is: "Does this respect existing preferences?"